When an application needs details about a single Claude model, it sends an HTTP GET request whose path ends in that model's identifier or alias. The Claude API route for this is shown below, with `{model_id}` standing in for the model of interest:

```
GET /v1/models/{model_id}
```

This beta endpoint belongs to the Models API and goes by the name Get a Model. Each request targets exactly one model, and the reply describes that model.